The Merchkit plugin for Claude requires a Merchkit account. According to its Claude marketplace listing, the plugin connects in one click with OAuth, so the user has no API key to create or paste. Access can be revoked at any time from Settings → API keys → Connected apps.